**Setting up a workspace or viewing an organization's workspaces from TypeScript**

To see which workspaces an organization has, code sends GET /v1/organizations/workspaces to the Claude API and receives a `WorkspacesPage`. The Anthropic TypeScript SDK wraps that request as `client.organization.workspaces.list`. Setting up another workspace uses the same URL with POST and receives a `Workspace`, wrapped as `client.organization.workspaces.create`. Because the path holds no workspace ID, each call is given just a params object.

```
// GET /v1/organizations/workspaces
client.organization.workspaces.list({ ...params })

// POST /v1/organizations/workspaces
client.organization.workspaces.create({ ...params })
```